A `configs` entry gives one tool in a Claude Managed Agents (beta) toolset a permission policy different from the toolset's `default_config`. This Python configuration leaves the agent toolset on `auto` while holding `bash` for approval; a default of `always_allow` works the same way:

```python
tools = [
    {
        "type": "agent_toolset_20260401",
        "default_config": {"permission_policy": {"type": "auto"}},
        "configs": [
            {"name": "bash", "permission_policy": {"type": "always_ask"}},
        ],
    },
]
```

Pass `tools` when you create the agent. For an `mcp_toolset`, set `name` to the tool name that the MCP server reports.